"Audit graders before believing persistent failures" is a measurement rule for eval-driven cost searches on Claude-powered apps. A persistent failure is a case that fails every round. The rule names the grader, which scores the app's outputs, as the first suspect for such a case. Checking it comes ahead of grinding further prompt content at the failure.